**`Device or resource busy` and other `mv` errors in the settings folder swap**

`Device or resource busy` from `mv`, during the swap of the settings folder on a Claude Desktop SSH host, is fixed by unmounting what is mounted on the folder, taking it out of `/etc/fstab`, and running the three swap lines again as root:

```bash
test -d /etc/claude-desktop-ssh.new &&
mv -fT /etc/claude-desktop-ssh /etc/claude-desktop-ssh.old &&
mv -fT /etc/claude-desktop-ssh.new /etc/claude-desktop-ssh && echo swapped
```

A different failure is that `mv` can't overwrite `/etc/claude-desktop-ssh.old`. In that case, rename `/etc/claude-desktop-ssh.old` and rerun the same three lines.